**Is there a way to manage my Amazon and Walmart ads from inside Claude?**

Yes. Adspirer Retail Ads is a plugin listed in the Claude plugin marketplace on claude.com, and it lets you run retail media on two platforms from Claude: Amazon Ads and Walmart Connect. The plugin works through Adspirer's hosted Retail Ads MCP server. MCP stands for Model Context Protocol, the standard that connects Claude to outside tools and data, and "hosted" means that Adspirer runs this server. The listing describes reporting, keyword research, finding wasted spend, and creating and optimizing Sponsored Products campaigns as the work the plugin covers.